A developer building a property management tool wants Claude to read lease PDFs. His Agent Skill, the instructions Claude loads from `SKILL.md`, says only "Use the pdf library to process the file." That line never says which package is meant and assumes it is already there.

A Skill should be explicit about dependencies instead:

````markdown
Install required package: `pip install pypdf`

Then use it:
```python
from pypdf import PdfReader
reader = PdfReader("file.pdf")
```
````

Required packages belong in the Skill's instructions and should be verified as available. The platform matters here. On claude.ai, Skills can install packages from npm and PyPI. On the Claude API, the code execution environment has no network access and no runtime package installation, so he must check the code execution tool documentation to confirm that the package he needs is available.